A founder sizing up a market has no particular supplier in mind yet. He wants to start from a whole category of spending: which categories exist, what one of them looks like overall, and which vendors sell in it.

The Ramp Data MCP, available to Claude users as the Ramp Data plugin in the Claude marketplace, has three tools named for categories. They belong to Ramp Rate, the part of Ramp Data about vendor adoption, pricing, and switching trends:

```
ramp_rate_list_categories
ramp_rate_get_category_summary
ramp_rate_get_category_vendors
```

The names line up with his three questions. `ramp_rate_list_categories` refers to the list of categories, `ramp_rate_get_category_summary` to a summary of one category, and `ramp_rate_get_category_vendors` to the vendors within a category. He can add Ramp Data to Claude from the marketplace page using "Add to Claude."